# How Claude Code sizes the context window of a pinned model

Pinning a model in Claude Code means setting a variable such as `ANTHROPIC_DEFAULT_OPUS_MODEL` to one version-specific ID, so that an alias like `opus` always resolves to it. The context window for that pinned ID depends on which model Claude Code matches the ID to.

An ID can match in more than one way. It matches when it contains the model's Anthropic API ID, which is why `us.anthropic.claude-opus-4-8` counts as Opus 4.8. It also matches when an entry in the `modelOverrides` setting, which maps Anthropic model IDs to provider-specific strings, maps the model to that ID.

Three defaults follow:

| Result of matching | Default window |
| - | - |
| A model with a native 1M window, such as Opus 4.8 or Sonnet 5 | 1M |
| Another model | 200K |
| No model matched | 1M |

Opus 4.6 and Sonnet 4.6 fall in the 200K row, and appending `[1m]` raises them to 1M:

```bash
export ANTHROPIC_DEFAULT_OPUS_MODEL='claude-opus-4-6[1m]'
```

Claude Code removes the suffix before the ID goes to the provider. Append it only when the underlying model supports 1M context. On Amazon Bedrock, Google Cloud's Agent Platform, and Microsoft Foundry, every variable that names Opus 4.6 or Sonnet 4.6 needs its own suffix to get 1M.

The unmatched row needs care. If the model behind an unmatched ID accepts less than 1M, set the real window. Versions before v2.1.323 assumed 200K for unmatched IDs, so on those versions append `[1m]` if the model accepts 1M.

An administrator can also leave the suffix out of `ANTHROPIC_DEFAULT_OPUS_MODEL`. Users then run `/model opus[1m]`, and Claude Code applies the suffix to whichever model the variable names. `/model sonnet[1m]` behaves the same way.